Claude artifacts (designs, decks, documents, dashboards, and small tools that open beside a conversation) can be created in a chat on Free, Pro, Max, Ultra, Team, and Enterprise plans. They are also available in Claude Code on every plan that includes Claude Code. Artifacts require the Cloud code execution and file creation setting to be turned on, and the updated Settings layout calls this setting Create and edit files. Free, Pro, Max, and Ultra users find it in Settings > Capabilities. On Team and Enterprise plans it is in Organization settings > Capabilities.